**My plan is to write one dazzling section on the hardest issue and let that carry the essay, even if I skip smaller issues. Would the bar-prep-questions skill back that strategy?**

It would not. The `/law-student:bar-prep-questions` skill in Anthropic's claude-for-legal repository takes the position that "Bar grading is about competence, not brilliance." In its view, an answer passes when it is complete, organized and accurate, and a brilliant but incomplete answer does not pass. Your plan produces the second kind. When Claude grades a practice essay under this skill, the issues you skipped appear in the feedback as missed, described as points left on the table.